**`shell: powershell` in Claude Code hook entries**

`shell: powershell` is the line added to a Claude Code hook entry on Windows, where hook scripts are written in PowerShell. A hook entry is the item that carries `type: command` and the `command` to run, for example under `PreToolUse` in a subagent's frontmatter. On Windows, both parts go together: the script is in PowerShell, and the entry includes this line.

```yaml
shell: powershell
```